**`SDKLiveTranscriptionStatus`**

`SDKLiveTranscriptionStatus` is the Windows Zoom Meeting SDK enum for the state of live transcription, passed to the `onLiveTranscriptionStatus` callback when that state changes. The captions guide in the Zoom plugin (anthropics/knowledge-work-plugins) shows four values: `Stop` is 0 for not running, `Start` is 1 for running, `User_Sub` is 2 for user subscribed, and `Connecting` is 10.

```cpp
enum SDKLiveTranscriptionStatus {
    SDK_LiveTranscription_Status_Stop = 0,    // Not running
    SDK_LiveTranscription_Status_Start = 1,   // Running
    SDK_LiveTranscription_Status_User_Sub = 2, // User subscribed
    SDK_LiveTranscription_Status_Connecting = 10  // Connecting
};
```